**Prompt caching benchmarks from a day of real traffic**

Prompt caching on Claude Platform can be judged by how much of an agent loop's input is read from the cache. Across a full day of real traffic, the median loop read 84%, and the top 10% of loops, coding or otherwise, read 94% or more. Once a task is well underway, a well-built loop pays full price on less than 1% of its input. A share under about 80% suggests that something is breaking the cache. The figures are Anthropic's own and directional.